**How to generate a client from the Zoom API v2 specification**

These steps follow the OpenAPI reference in the partner-built Zoom plugin for Claude (anthropics/knowledge-work-plugins) and are meant for people who still need the specification, for instance for custom tooling. The input is `openapi.v2.json` from github.com/zoom/api, a deprecated Swagger 2.0 JSON file that was last updated in November 2018 and describes about 103 endpoints rather than the full API.

1. Download the file under the name `zoom-api-v2.json`.

```bash
curl -o zoom-api-v2.json \
  https://raw.githubusercontent.com/zoom/api/442998230a148f403c3d1de1fe7aa54937354fa9/openapi.v2.json
```

2. Validate the JSON and repair it before generating anything, because invalid syntax is one of the known issues in Zoom's specifications.

3. Install the generator globally and run it for TypeScript.

```bash
npm install @openapitools/openapi-generator-cli -g

openapi-generator-cli generate \
  -i zoom-api-v2.json \
  -g typescript-fetch \
  -o ./zoom-client
```

A Python client uses the same command with `-g python` and `-o ./zoom-client-python`.

4. Expect other errors, since the plugin warns of further known issues that may break code generation. Enum type mismatches call for fixing the integer/string enum definitions by hand. Missing required fields have to be added to the generated models.

5. Cover newer endpoints with manual API calls, because the endpoints in the file are outdated. The plugin names two places for the most up-to-date documentation: the REST API Reference at https://developers.zoom.us/docs/api/rest/reference/zoom-api/methods/ and the API Changelog at https://developers.zoom.us/changelog/.